The sample service map in Anthropic's "Ship Your First Managed Agent" workshop, `memory-seed/service-map.md`, carries a lesson for on-call triage. In the workshop's fictional e-commerce stack, checkout and cart share the database `db-primary`, and when one of them hammers it, the other suffers. According to the map, a page (an on-call alert) on cart with no cart deploy is very often checkout's problem, and the same holds the other way round. Its advice reads: "Check `db-primary` metrics before blaming the paged service."